# Configuration review: proposed telemetry settings for Claude Code in the terminal

An administrator proposes these Enterprise Admin Console values, wanting tool details and computer names at an OpenTelemetry collector that a vendor runs:

* **OTLP endpoint**: the vendor's collector
* **Content capture**: tool details and raw API bodies
* **Collector authentication**: **Reuse the inference credential**
* JSON settings: `OTEL_RESOURCE_INCLUDE_HOST` set to `1` in `env`

**Comment 1: raw API bodies export more than the stated goal.** Claude Code sends content only when it is selected, but raw API bodies are full requests and responses. Prompts, responses, and tool content would reach the collector even though they are unselected. Select only tool details. The prompts option also has a side effect, since it sends responses too.

**Comment 2: change the authentication.** With this value, Claude Code gives the collector the bearer token, if there is one, from the **Helper script**, the gateway's sign-in, or the identity provider. That token can make model requests as the developer, so the option is only for a collector that the organization operates. An expired token also means data goes without a valid token until the next model request, and refused data is lost.

**Comment 3: the host variable works, with conditions.** Claude Code 2.1.336 or later adds `host.name` and `host.id`, the computer's name and ID, to each record. The console value replaces what the developer's settings and the computer's managed settings say. If someone later clears **OTLP endpoint** and leaves the variable, the name goes to the collector named in the developer's or the computer's settings.

**Comment 4: the local copy can't verify the collector.** Claude Code stores a copy of the console settings in its configuration directory, `~/.claude` by default, but that copy omits the connection and the collector's address and headers.